**I run a small Etsy shop and saw something called Bulk Edit Listings for Etsy in the Claude marketplace. What does it actually do?**

Bulk Edit Listings for Etsy is a plugin in the Claude marketplace for Etsy sellers who need to change many listings in one go. It can change prices, add tags, set the category, colour or occasion, and switch the shipping profile across a batch of listings. You get to see every listing as it looks before and after the change. The plugin can also schedule a change and undo edits, so a bulk update can be timed or reversed.